**Advice column: "I cut my schemas down to one and Vertex AI still says 529"**

*Dear Platform Desk,* my app turns product listings into structured records with Claude Opus 5.6 on Vertex AI. It used to send a separate JSON output schema for each category. I merged them into one, and bulk imports still return 529. What did I miss?

*Dear Merger,* your change was a reasonable one. On Claude Opus 5.6 and Claude Sonnet 5.6, an organization that uses up its time for compiling JSON output schemas hits `schema_compilation_rate_limit_exceeded`, and the two general remedies are to retry later or to send fewer different schemas.

Your platform adds a condition. On Vertex AI and on Amazon Bedrock, this error appears as a 529, and it is more likely even when a single schema is all you send. The same higher likelihood holds with HIPAA readiness or a customer-managed encryption key. In all of these settings the advice is to send requests more slowly, so the pace of your bulk import is the next thing to change.

Your 529s might instead be ordinary overload, caused by high API demand or by service capacity being reached. For that case the recommended measures are retrying with exponential backoff (waits that grow after each failure), spreading requests over time, and request queuing.

Conveniently, one design serves both explanations. Place the listings in a queue, let a worker release them at a modest rate, and stretch the import across a longer window instead of submitting everything at once. That lowers the sending rate for the schema compilation limit on Vertex AI, and it applies the queuing and spreading that are recommended for overload.